Sorting labels alphabetically seemed tidy, so the test script for a Claude-powered home renovation estimator does it before saving. Now the eval table is divided by words like "easy" and "contractor", while the developer wanted to compare kitchens, bathrooms and roofing.

Position carries meaning in the `tags` list of a `results.jsonl` row, the per-case record in the `/claude-api build-eval` layout. `tags[0]` is the primary grouping key and becomes the section header in the eval table. It should hold the cut that matters most to the user, whether topic, task type or difficulty bucket. All later entries render as chips, small labels next to the prompt, in both the eval and transcript views.

Removing the sort and writing the room type first fixes the grouping:

```json
{"prompt_id": "reno-014", "tags": ["kitchen", "hard", "contractor"]}
```